Performance Tips, one part of Troubleshooting in the data-context-extractor skill's generated skill template (Anthropic's data plugin, anthropics/knowledge-work-plugins), gives three pieces of query advice whose bracketed names are replaced with a company's own column and table names when the skill is generated:

```markdown
### Performance Tips
- Filter by `[PARTITION_COLUMN]` first to reduce data scanned
- For large tables, use `LIMIT` during exploration
- Prefer `[AGGREGATED_TABLE]` over `[RAW_TABLE]` when possible
```